A language model can be given extra context in the form of structured data or content held by a server. Within the Model Context Protocol (MCP), one server primitive, meaning one of the fundamental building blocks that servers provide, exists to supply this kind of material to the model. The 2026-07-28 MCP specification names that primitive Resources.